**I came across Apify while browsing the Claude marketplace. I assumed it was one scraper built for one job. Is that right?**

No, Apify is a marketplace of many tools. Its Claude marketplace listing says: "Apify is the world's largest marketplace of tools for web scraping, crawling, data extraction, and web automation." The "world's largest" ranking is the listing's claim about Apify. The four kinds of tool it names are scraping, crawling, data extraction and web automation, and the listing's summary line refers to thousands of scrapers, crawlers and automations on Apify Store.